**The final round of the `update_work_item` example in MCP SEP-2322**

The final round of the Azure DevOps example in Model Context Protocol SEP-2322 (Multi Round-Trip Requests, created 2026-02-03, Final status) combines two inputs. The server decodes `requestState`, the string it sent earlier and the client echoed, to recover the resolution. It reads `inputResponses`, the client's newest answers, to get the ID of the work item that the bug duplicates. With all required fields in hand, it finishes the tool call with `"resultType": "complete"`.

```json
{
  "jsonrpc": "2.0",
  "id": 3,
  "result": {
    "resultType": "complete",
    "content": [
      {
        "type": "text",
        "text": "Bug #4522 resolved as Duplicate of Bug #4301. State set to Resolved and duplicate link created."
      }
    ],
    "isError": false
  }
}
```